**Q: Can we get our organization's data out of Claude Enterprise all at once, for a backup?**

Yes. Claude Enterprise supports exporting organization data in bulk, and backup is one of the purposes that the export is meant for. The other two are compliance and migration, so the same capability applies whether you want to keep a copy, meet a compliance obligation, or move your data. Separately, if you need programmatic access rather than a bulk export, the Compliance API in Claude Enterprise can export conversations and serves data loss prevention, eDiscovery, and regulatory needs.